Before each nightly bulk job, a recruiting platform's script strips every piece of Claude's earlier reasoning from its interview-prep chats on `claude-sonnet-5-6`. The author wrote it fearing that a changed system prompt would make the whole job fail with a 400.

For the Message Batches API, that fear doesn't apply when `prefix_mismatch_behavior` is left unset. A changed `system` prompt does make thinking blocks fail the prefix check, which compares the content before a block with what it was when Claude produced it. With no setting on the item, though, the API removes those invalid blocks instead of returning "The block is bound to a different conversation". On some models it can let them through instead, so removal isn't guaranteed. For a fixed outcome, set `params.thinking.block_binding.prefix_mismatch_behavior` on the item, using the beta header `anthropic-beta: thinking-binding-controls-2026-08-01`.